**Why a Claude Code install error in PowerShell can name a type instead of quoting a page**

The Claude Code install script is PowerShell code, which doesn't parse as XML. So when `irm` succeeds in parsing the install response as XML, that response can't have been the script. In that case `irm` hands `iex` an XML object rather than text, and `iex` treats the object's type name as a command it can't recognize. System language and PowerShell version change most of the message, but one string is reliable to look for: `System.Xml.XmlDocument`.